# Four mistaken assumptions about MCP tunnel upgrades

Operators of Claude Enterprise MCP tunnels can go wrong on each of these points.

**"The deployment tool rejects unsigned artifacts."** Helm, Argo CD and Docker don't check the release signatures. Anthropic's release workflow signs the Helm chart and two images, `tunnel-gateway` (the proxy) and `tunnel-client`, but checking those signatures is the operator's job before every install or upgrade.

**"The digest in `PROXY_IMAGE` only affects the proxy container."** On Docker Compose, the daily renewal also runs the image named in `PROXY_IMAGE`. Put only a digest there that you verified or built. Helm installs follow a matching rule: after rendering the chart to `rendered.yaml`, continue only when each `image` carries a digest verified or built for this release.

**"Every tunnel can move forward by upgrading."** A tunnel whose page in **Organization settings > Tunnels** displays "This is a beta tunnel" runs Helm chart 2 or earlier, or the Docker Compose file from the research preview. It gets replaced by a new tunnel. For this tunnel, and for those showing "Use connect tokens for this tunnel" or a **Beta token**, the banner or token sets the path. The **Beta** badge doesn't.

**"There is one way to apply the new release."** A single Docker Compose host that must keep serving uses the procedure for applying a change with no gap. Other cases use the regular procedure. Kubernetes installs have an added duty: use the new release's chart version and digest, and keep a record of both, since later changes depend on them.